# Code review: an inventory sync that fetches deleted resources

The Python function below keeps an inventory of Claude Managed Agents resources current from webhooks (beta). `event` is a verified, parsed delivery; `fetch_object` and `inventory` are the application's own helpers.

```python
def sync(event):
    kind = event["data"]["type"]
    object_id = event["data"]["id"]
    inventory.save(object_id, fetch_object(kind, object_id))
```

**What is right.** The function fetches before saving. Deliveries contain the `type` and `id` but not the object, so a `GET` call is required. That design keeps payloads small and prevents retries from carrying outdated data.

**What breaks.** Deletion events leave nothing to fetch, so each must be treated as final:

```python
FINAL = {
    "session.deleted", "vault.deleted", "vault_credential.deleted",
    "agent.deleted", "deployment.deleted", "environment.deleted",
}

def sync(event):
    kind = event["data"]["type"]
    object_id = event["data"]["id"]
    if kind in FINAL:
        inventory.remove(object_id)
        return
    inventory.save(object_id, fetch_object(kind, object_id))
```

**Vault cascades.** One vault action can call this function many times. Deleting a vault sends `vault.deleted` plus a `vault_credential.deleted` for each credential inside it, and archiving sends `vault.archived` plus one `vault_credential.archived` per credential. With those subscriptions, and `vault.created` and `vault_credential.created` for new entries, the handler needs no loop over a vault's credentials.

**Environments.** Subscribe to `environment.created`, `environment.updated`, `environment.archived` and `environment.deleted`. An archived environment can still produce `environment.deleted` later, so its row must stay removable. Tests should expect silence from a no-op update and from archiving twice. An environment's work items send no webhooks, so this inventory cannot track them.